**Q: Complete beginner here. What's the sequence of calls to get a C++ program into a Zoom Video SDK session on Linux?**

There are four moves in the session-join pattern from the Zoom plugin's Video SDK for Linux guide. Create the SDK object with `CreateZoomVideoSDKObj()`. Register a delegate, your class that implements `IZoomVideoSDKDelegate` and receives SDK events, with `addListener`. Fill in a `ZoomVideoSDKSessionContext` describing the session. Finally, pass it to `joinSession`, which returns an `IZoomVideoSDKSession*`.

```cpp
IZoomVideoSDK* sdk = CreateZoomVideoSDKObj();
sdk->addListener(new MyDelegate());

ZoomVideoSDKSessionContext ctx;
ctx.sessionName = "my-session";
ctx.userName = "Linux Bot";
ctx.token = "jwt-token";

IZoomVideoSDKSession* session = sdk->joinSession(ctx);
```

The guide's full example also sets audio and video options on `ctx` before joining.